**Q: I've run marketing teams for years, and custom ad tooling always meant pulling in engineering. Does Anthropic's growth marketer really claim that's changed?**

Yes. Austin Lau, a growth marketer at Anthropic, said in the company's January 26, 2026 article that a few years earlier, building something like his ad workflows would probably have needed a team of engineers in support. With a tool like Claude Code, he said, he could build these things himself as a non-technical marketer. He summed up his view this way: "the gap between 'I wish this existed' and 'I can actually build this myself' is actually much smaller than people realize." The tools he had built were a Figma plugin for ad creative variations and a Google Ads copy workflow.